**Why a DevSecOps company brought Claude to its own teams**

Better content, deeper data insights and faster sales cycles were the three goals that led one North American software company to give its teams Claude. The product it chose was Claude for Work, also referred to as the Claude Enterprise plan. That company is GitLab, which Anthropic's customer case study lists as medium-sized and calls the leading AI-powered DevSecOps (development, security and operations) platform.